**Light-touch MCP control in Claude Code**

To let Claude Code users add any MCP server they like, an administrator deploys no managed MCP configuration and, where the Enterprise Admin Console is in use, leaves **Allow local MCP servers** switched on. A step up from that is shutting out only the particular servers known to be bad. Those servers go in `deniedMcpServers`, which gives the pattern called "denylist only."